A physical-therapy network uses Claude to turn treatment records into discharge letters. Reasoning that more safeguards can only help with patient data, a developer proposes moving this job into a safeguarded workspace and cites the company's signed agreement with Anthropic.

The proposal should be rejected. Enterprise Frontier Safeguards (EFS), a beta feature on Claude Platform, is not a HIPAA-eligible service and is not covered under a Business Associate Agreement (BAA). Protected health information (PHI), such as those treatment records, must not be sent to a workspace that uses EFS.

The limit also applies at the access stage. On Claude Platform, accepting the terms gives EFS access only to organizations that don't process PHI, and holding a BAA with Anthropic doesn't change that. The discharge-letter job stays in an organization that doesn't get EFS.